Letting a new teammate send requests to Claude Models on Google Cloud (Google managed) involves both credentials and authorization. The teammate's identity needs Google Cloud credentials, and that identity must also hold a suitable IAM role. A role qualifies by what it contains, so Agent Platform User (`roles/aiplatform.user`) is an example and not the only possibility. The permission to look for in the role is `aiplatform.endpoints.predict`.